**Q: How do I build `srt-proxy` into one file?**

The anthropics/sandbox-runtime repository, home of Anthropic's Sandbox Runtime, has two build scripts for `srt-proxy`, its standalone HTTP proxy:

```sh
bun run build:srt-proxy
bun run build:srt-proxy-node
```

The first, `build:srt-proxy`, compiles a single executable. In that executable, autoloading is turned off for `.env`, `bunfig.toml`, `tsconfig.json` and `package.json`. The second, `build:srt-proxy-node`, produces a single-file Node bundle instead. Both scripts are launched with `bun run`, though only the second yields something meant for Node, where the proxy needs version 22.12 or later.